monday Agents is a monday.com capability that lets teams build custom agents using prompts and choose Claude as the model. The platform then gives the agent a name, a face, and a place on the board where anyone can assign it work. An August 2026 claude.com article lists it as one of four ways customers use Claude inside monday.com.